**Choosing Foundry hosting by the model you need**

Suppose an application on Microsoft Foundry needs Claude Opus 5.6 with adaptive thinking, the feature that lets Claude pick its reasoning depth for each request. The Azure-hosted option does not list that model. It also omits Claude Opus 4.7, Claude Opus 4.6, Claude Sonnet 4.6, and versions 5, 5.1 and 5.2 of Claude Fable and Claude Mythos. All of them are listed with adaptive thinking through the Messages API on Microsoft Foundry (hosted on Anthropic).